**Questions and answers about the Era Context plugin**

*What is Era Context, and where is it found?*
It is a plugin for managing personal finances using Claude. Its page in the Claude marketplace is at claude.com/marketplace/plugins/era-context and carries an "Add to Claude" link.

*Which tool names refer to accounts?*
Three do. `connections__connect_bank_account` is the only tool with the connections prefix, the part of the name before the double underscore. `accounts__list_financial_accounts` and `accounts__check_account_balance` are the two with the accounts prefix.

*Does the plugin have tools for billing?*
Yes, it has three. They are `billing__list_plans`, `billing__get_current_plan` and `billing__upgrade`.

*Which group of tools is the largest?*
The knowledge group is, with eight tools:

```
knowledge__confirm_or_reject_inference
knowledge__defer_question
knowledge__forget
knowledge__get_financial_context_and_overview
knowledge__get_pending_questions
knowledge__recall_history
knowledge__remember
knowledge__show_question_ui
```

*What do the knowledge tool names cover?*
Read by their wording, they fall into a few sets. Remember, forget and recall history are memory actions. Getting pending questions, deferring a question and showing a question UI all involve questions. The last two name confirming or rejecting an inference and getting a financial context and overview.

*How do these groups compare in size?*
The accounts, connections and billing groups hold six tools combined (two, one and three), which is two fewer than the knowledge group holds by itself.